Anthropic reaches a SPIRE trust domain's signing keys in two hops when the OIDC Discovery Provider is public. It first fetches `/.well-known/openid-configuration` from the provider, then follows the `jwks_uri` that document returns. To get this behavior for SPIFFE workloads calling the Claude API, register a federation issuer whose `issuer_url` is the provider's public URL and whose `jwks` type is `discovery`. A name, here `spire-prod`, completes the three fields:

```json
{
  "name": "spire-prod",
  "issuer_url": "https://oidc-discovery.prod.example.com",
  "jwks": { "type": "discovery" }
}
```